Nadia maintains a note-taking server that runs as a local process, and she keys draft notes by process: one process, one conversation. Then a tester finds lines from a travel-planning chat inside a draft about budgets.

The client did nothing wrong. In the Model Context Protocol (MCP), specification 2026-07-28, an open connection such as a STDIO process is neither a conversation nor a session. Clients are allowed to interleave unrelated requests on one transport. A server must not use the identity of the connection or process as a stand-in for conversation or session continuity.

Nadia's remedy is to stop grouping drafts by process. A draft that builds up over several calls is state spanning requests, which MCP says MUST be referenced by an explicit identifier that the client supplies on every request.